`confidence: float` and `tags: list[str]` are the two fields in Claude Platform's Python feedback example that are not plain strings. The first holds a numeric confidence score and the second holds a list of tags. They sit in the same Pydantic model as the string fields `category` and `sentiment`, which shows that a schema for structured outputs (responses that follow a JSON schema sent with the request) can mix field types.

```python
from pydantic import BaseModel


class Classification(BaseModel):
    category: str
    confidence: float
    tags: list[str]
    sentiment: str
```